**Q: We deploy nearly everything as Helm charts at my company. I heard the Kubernetes MCP Server handles charts too, not only raw kubectl operations. Did I hear that right?**

You did. The Kubernetes MCP Server, listed in the Claude plugin marketplace, includes three tools for Helm charts alongside its kubectl tools:

- `install_helm_chart`
- `upgrade_helm_chart`
- `uninstall_helm_chart`

As the names indicate, they cover installing, upgrading and uninstalling a chart. Helm itself appears in the listing's setup steps as an optional item: Helm v3, installed and in your PATH. The required items are separate from that. You need kubectl in your PATH, a valid kubeconfig file with contexts configured, and access to a Kubernetes cluster configured for kubectl.